The `Authorization` header carries either admin credential on Claude Platform, an Admin API key or an access token with the `org:admin` scope, in the form `Bearer <credential>`. For an Admin API key there is a second option, the `x-api-key` header. That alternative is given for keys, so a token goes in `Authorization`.

```text
Authorization: Bearer <credential>
```